"No implicit local execution" is a rule in SEP-2640, the Model Context Protocol (MCP) Skills Extension (created 2026-04-23, status Final). Host applications MUST NOT let skill content served over MCP cause code to run on the host without explicit per-skill user approval. The rule has two parts. Declarative fields that the host parses, such as hooks and frontmatter scripts, MUST be ignored or placed behind approval. Code-execution tool calls issued while the model is acting on an MCP-served skill MUST pass the same approval gate, whether they run a script bundled in the skill or an arbitrary command the skill specifies.